The `ssh:` line is part of the details of Claude Desktop's "Ask your IT team to fix the configured SSH program" card on Windows, and it is the line to read when the card has no `Claude needs:` line. With a per-user OpenSSH client (one under `AppData\Local`, supported from Claude Desktop 4.4212.0), an `ssh:` line that shows `%LOCALAPPDATA%` means that Claude Desktop rejected the value of `sshClientPath`, the setting that names the client. To learn why, open `ssh.log` in the logs directory and find the last line that contains `sshClientPath begins with`.